Two colleagues compare notes about a `path couldn't be checked` error in Claude Code. For Marta, the plugin mostly works and only its skills are missing. For Owen, the whole plugin is gone. They wonder how one error can have both effects.

The error means Claude Code asked the operating system whether a plugin path exists and received an error other than "not found", so it doesn't load what that path names. The damage depends on which path failed. If it is one of the plugin's default component locations, such as the `skills/` folder, the `monitors/monitors.json` file or a `SKILL.md` at the plugin root, the plugin's other components still load. That is Marta's case. If the failing path is the plugin's own directory, nothing from that plugin loads, which is what Owen sees.